**Q: StockPilot forecasting skill: when is a plain rolling mean allowed?**

Only when four conditions are met together. In Anthropic's StockPilot workshop, an inventory agent for an outdoor-gear retailer, the `forecasting` skill uses the name Path A for the case where the agent computes the forecast itself by running code. The conditions are:

- The horizon (how far ahead the forecast looks) is 14 days or less.
- The product's `is_seasonal` flag is 0.
- The product's `promo_next_month` flag is 0.
- The task doesn't mention a promo, holiday, or trend change.

The skill requires all four, so a 10-day forecast for a product with `is_seasonal` set to 1 does not qualify. When they all hold, the forecast is just a rolling mean.